The dashboard for a language-tutoring app built on the Claude API charts how many reasoning failures each request reports. Long lessons look far worse than short ones, and the developer suspects that something degrades as a lesson goes on.

The chart is measuring conversation length. Under preserved thinking, a `thinking` block sent back from an earlier turn goes through the prefix check, which tests whether the conversation before it is unchanged. A block made stale by an edit fails that check again on each later request. One edit early in a lesson is therefore reported repeatedly in `input_transformations`, and an entries-per-request figure can only climb as the conversation grows.

The useful report counts breaks. For each conversation, record whether it had a first break and the turn at which that break occurred, then report how many conversations broke and where.